An engineer at a robotics lab wants a Slack channel's profile page to show which connectors and repositories Claude was granted there. She looks for a call that takes a channel and returns its access, and finds none.

In Claude Tag, that access comes in Bundles, which are named sets of access. The Claude Tag API (beta, Claude Enterprise organizations only) has no endpoint that lists the Bundles of one channel or workspace, so the lookup runs the other way. Each Bundle has targets, which are its attachments to channels and workspaces.

She calls List Bundles, lists every Bundle's targets, and keeps the Bundles whose target carries her channel's `slch_` ID or its workspace's `slws_` ID, since a workspace target also covers the workspace's channels. Targets don't show all of Claude's access, so claude.ai still needs checking for attachments elsewhere, such as the Slack defaults.